`needs_revision` and `satisfied` send an outcome in opposite directions. In Claude Managed Agents (beta), an outcome is a task that runs through an iterate, grade and revise loop against a rubric, and each grading pass ends with a `result` on `span.outcome_evaluation_end`. With `needs_revision`, the agent starts another iteration. With `satisfied`, the outcome has reached a terminal state and the session moves to `idle`. A client that sees the first value keeps watching, while the second means that this outcome is over.